Complying with law and combating misuse are the two exceptions in one of Anthropic's Zero Data Retention (ZDR) arrangements. Outside them, Anthropic keeps no prompts or responses once the API response has been returned. The arrangement applies real-time safeguards but runs no automated safety monitoring, the cross-request misuse analysis found in Enterprise Frontier Safeguards (EFS, in beta). Its name is Legacy ZDR.